**I'm new to Zoom Cobrowse and keep seeing `role_type` 1. Who is that, and how do I wire them in?**

In the Zoom Cobrowse SDK, `role_type` 1 is the customer, meaning the user who shares their browser session. You integrate this role into your website, and you can load the SDK either through CDN or through npm. Like the other role, the agent (`role_type` 2), the customer needs a JWT. In the most common production flow described by the zoom-cobrowse-sdk skill, part of the Zoom plugin in Anthropic's knowledge-work-plugins repository, the customer with `role_type=1` starts the session first.